**How do I tell which version of the session viewer ships in `ant`?**

Read the `session-viewer-build` meta tag inside the vendored file. The `ant` CLI, the official CLI for the Claude Platform, carries a prebuilt build of the Console session viewer as `viewer.html.gz`, found in `internal/sessions/web/viewer/` of the anthropics/anthropic-cli repository and served by `ant beta:sessions connect --web`. Since the file is stored gzipped, decompress it to standard output and filter for the tag. From that directory, run:

```sh
gunzip -c viewer.html.gz | grep -o '<meta name="session-viewer-build"[^>]*>'
```

The command prints the matching meta tag, which identifies the build that is vendored.